To redact a memory version with the Claude Platform's beta Bedrock API, a client sends `POST /anthropic/v1/memory_stores/{memory_store_id}/memory_versions/{memory_version_id}/redact`, the operation titled Redact a Memory Version. Looking at that version uses `GET` on the same path minus `/redact`, which is Retrieve a Memory Version. Listing the versions in a memory store uses `GET /anthropic/v1/memory_stores/{memory_store_id}/memory_versions`, known as List Memory Versions.